A stock-photo marketplace captions uploads with Claude. Its captioning worker is Python, its admin panel is TypeScript and its older seller portal is PHP. A developer ports a "show our Claude ceilings" helper from the worker to the other two, pastes the Python attribute name, and finds that it doesn't match.

The helper uses the Rate Limits API, and each SDK spells the accessor in its own style. There is one accessor for organization limits and one for workspace limits:

| SDK | Organization limits | Workspace limits |
|---|---|---|
| Python | `client.organization.rate_limits` | `client.organization.workspaces.rate_limits` |
| TypeScript | `client.organization.rateLimits` | `client.organization.workspaces.rateLimits` |
| PHP | `$client->organization->rateLimits` | `$client->organization->workspaces->rateLimits` |

Python uses an underscore, while TypeScript and PHP write `rateLimits`. In all three languages the endpoints are part of the Admin API, so a key scoped to a single workspace doesn't work. The SDK's default client reads the Admin API key from `ANTHROPIC_API_KEY`.